The compiler rejects a plain text value where a podcast-transcript cleanup service sets how its agent's tools get permission to run. The Go developer had typed the policy's name as a string and expected it to be accepted.

In the Go SDK, Claude Managed Agents expresses this setting as a typed union, a struct in which one field selects the variant. `PermissionPolicy` lives inside `anthropic.BetaManagedAgentsAgentToolsetDefaultConfigParams`, the default settings for the agent toolset. Its value is an `anthropic.BetaManagedAgentsAgentToolsetDefaultConfigParamsPermissionPolicyUnion`. The auto permission policy is chosen by setting `OfAuto` to an empty struct pointer:

```go
DefaultConfig: anthropic.BetaManagedAgentsAgentToolsetDefaultConfigParams{
    PermissionPolicy: anthropic.BetaManagedAgentsAgentToolsetDefaultConfigParamsPermissionPolicyUnion{
        OfAuto: &anthropic.BetaManagedAgentsAutoPolicyParam{},
    },
},
```

She places this block in the `anthropic.BetaManagedAgentsAgentToolset20260401Params` that her `Tools` entry passes as `OfAgentToolset20260401`, and then she creates the agent with `client.Beta.Agents.New`.